Redirecting back to Claude is the wrong ending for a callback you can't verify and for a request that has gone stale. In the beta flow that lets people sign up with Claude while adding your connector, an unrecognized `state`, an absent `iss`, or an incorrect `iss` calls for an error page that you host. A Claude authorization request saved over 30 minutes ago calls for no redirect, since Claude refuses it. Neither case uses the `redirect_uri` from Claude's request.